**So `acf4766b` is the replacement for the ECDSA key on Anthropic's Access Transparency log, and I can drop the old one in 2027?**

Keep the ECDSA key, because `acf4766b` is an addition. From 2027-02-05 it signs checkpoints of the Access Transparency transparency log (beta) alongside the ECDSA key `1dff5fe4`. Checkpoints are the signed statements that commit to every entry in your organization's log, and those served from that date carry a signature from each key.

The added key uses ML-DSA-65, the signature scheme of FIPS 204:

- Key hash: `acf4766b`
- SHA-256 fingerprint: `acf4766bb0f726acbfadbd97c1234eaafdc2ff8442dbc7e56f4b8ac8528d336a`
- Algorithm: `ml_dsa_65`
- Status: signs alongside `1dff5fe4` from 2027-02-05

Anthropic lists both keys in its published key fingerprints table, outside the API.